**Q: We already have working code that creates plugins through the Claude Enterprise Plugins API. How much of it carries over to uploading a follow-up version?**

Most of it does. The body of `POST /v1/organizations/plugins/{plugin_id}/versions` has the same `files[]` and `release_notes` fields as the request that creates a plugin, and the same upload requirements apply.

One rule is added: the `name` in the uploaded manifest must equal the existing plugin's `name`. If the plugin's `name` is `sales-toolkit`, the manifest has to say `sales-toolkit` too. A mismatch returns `400`, and the fix is to correct the manifest `name`.

An upload that breaks the upload requirements also returns `400`. Size has its own status: a request body over 200 MB returns `413`.